In a tabletop role-playing app, Claude acts as game master over a long session, with the rulebook cached at the start of the conversation. Combat turns ask for one JSON shape and dialogue turns ask for another. The developer sees the cache stop helping each time a fight begins or ends.

The shape of each reply comes from `output_config.format`, the JSON outputs setting of Claude's structured outputs. Changing that setting invalidates any prompt cache for the conversation thread, so each swap between the combat and dialogue schemas invalidates the cache.

Keeping one format for the whole session avoids that invalidation. The app can define a single schema that lists the fields for both kinds of turn, such as narration, speaker and damage dealt, along with a field that names the turn type. It then sends that identical format with every request in the thread.